**The paypal-routing skill**

`paypal-routing` is a skill in the PayPal plugin for Claude, and its job is to route PayPal developer questions. The topics named for it in the Claude marketplace listing are PayPal payments, subscriptions, checkout, invoices, disputes, webhooks, BNPL (buy now, pay later), Venmo, SDK v5 and v6, Fastlane, Braintree Fastlane, `braintree-web` and accelerated guest checkout.